# Troubleshooting the Claude Cookbook's Python Admin API Wrapper

`AnthropicAdminAPI` is the Python class that the Claude Cookbook uses to call the Usage & Cost Admin API, which reports an organization's Claude API usage and costs. The entries below match its errors to their causes.

**"Admin API key required. Set ANTHROPIC_ADMIN_API_KEY environment variable."**
The constructor received no key and found none in `ANTHROPIC_ADMIN_API_KEY`, so it raised a `ValueError`. Set the variable or pass a key in.

**"Invalid Admin API key format."**
This `ValueError` also comes from the constructor, before any request goes out. The key does not begin with `sk-ant-admin`.

**"Invalid API key or insufficient permissions"**
The server answered HTTP 401, which the wrapper converts to a `ValueError`. Check the key itself. If you have modified the wrapper, confirm that it still sends GET requests under the right base URL, passes options as query parameters, and uses these headers:

```python
self.base_url = "https://api.anthropic.com/v1/organizations"
self.headers = {
    "anthropic-version": "2023-06-01",
    "x-api-key": self.api_key,
    "Content-Type": "application/json",
}
```

**"Rate limit exceeded - try again later"**
The server answered HTTP 429, and the wrapper raised a `requests.exceptions.RequestException`. Wait before sending the request again.

**The request times out.**
The wrapper passes `timeout=30` to `requests.get`, which sets a 30-second timeout on each call.

**Your timestamps do not sit on bucket boundaries.**
The Messages Usage API aggregates tokens into time buckets, which are fixed intervals. For daily buckets, compute timestamps from the beginning of the UTC day, as the wrapper's connection test does with `datetime.combine(datetime.utcnow(), time.min)`.